**Do the binder-gauntlet skill's checks eat into my GPU budget?**

The cheap ones don't. Binder Gauntlet is the guide to designing de novo miniprotein binders in Anthropic's anthropics/life-sciences GitHub repository, and step 5 of its step catalogue is the set of in-loop checks from the `binder-gauntlet` skill. The inexpensive checks cover things like sequence composition, similarity to the target and to the target's known partners, and liabilities. They run on CPU, wherever Claude Code is running, against the `designs.csv` table, and they are repeated in every selection round at no GPU cost. The skill also asks for structural controls, which are different: they are extra complex re-prediction (step 3) runs, and step 3 is GPU work.